The bash allowlist and blocked patterns of Anthropic's re:Invent 2025 coding agent demo live in `src/config.py` as `ALLOWED_BASH_COMMANDS` and the `BLOCKED_*_PATTERNS` constants, and `src/security.py` reads them from there. That security module provides three hooks: `bash_security_hook`, `universal_path_security_hook` and `track_read_hook`. In the riv2025-long-horizon-coding-agent-demo repository, the script that brings these hooks together with every config constant, `TokenTracker` (`src/token_tracker.py`), `LoggingManager` (`src/logging_utils.py`) and `get_project_prompts_dir` (`src/session_manager.py`) is `claude_code.py`.